Jonas, a mobile developer, complains to his administrator that Claude's shell commands are already confined by company policy, yet Claude Code still asks him to approve routine test runs. He wonders whether something is broken.

Nothing is. The company requires Bash sandboxing, which limits where Claude's shell commands can write and which servers they can reach, and its managed settings have `sandbox.autoAllowBashIfSandboxed` set to `false`. With that value, sandboxed commands follow the permission rules and the permission mode, so being sandboxed does not by itself approve a command.

If the administrator wants fewer prompts, she can change the key in the managed policy:

```json
{
  "sandbox": {
    "enabled": true,
    "autoAllowBashIfSandboxed": true
  }
}
```

The value `true` turns on auto-allow, which approves most sandboxed Bash commands with no prompt. It covers most of them and not all, so Jonas may still see some prompts.